The anthropics/commerce-agents repository ships no eval harness. Its commerce-evals skill gives the reason: a case only means something against the builder's own catalog, orders, and fixtures, so the suite belongs to the builder. The skill also divides the testing work. Gate behavior that needs no model, meaning provenance, caps, guardrails, and approval, is unit-tested with `FakeClient` in `commerce_common/testing.py` (under `commerce-common/` in the repo). Evals are reserved for what the model decides.